**How to prepare a Claude API tool loop for its first async call**

Follow these steps when a custom tool, such as a video export that runs for minutes on another system, shouldn't stall a Messages API conversation on the Claude API.

1. **Confirm the model in code.** Before sending any request, look the model up in the Models API and read `capabilities.async_tools.supported`. Async tools are available on select models only, and this value tells your program whether the configured model is one of them.

2. **Declare the wait tool.** Add it to `tools` alongside your own tools. Claude calls it when nothing remains to do or say until a result comes in, and your application answers it.

3. **Answer the slow call right away.** Start the export, then send a `tool_result` block whose `status` is `"running"`. This running result leaves the call open.

4. **Close the call.** When the export finishes, send a final result, meaning any `tool_result` block for that call without `status: "running"`.

5. **Know which data terms now apply.** A `/v1/messages` request that uses the wait tool or a `status: "running"` result comes under the terms for async tools. Those terms make it eligible for zero data retention (ZDR), with restrictions for Covered Models and not on a message thread, and not eligible for HIPAA.

6. **Check whether the conversation is on a message thread.** Threads aren't ZDR eligible. If the export is started from one, the thread's own retention governs the whole conversation, including the export call while it is still running.